Seeing every rule defined for the hookify plugin takes one command:

```
/hookify:list
```

Getting rid of a rule is a matter of removing a file. Hookify stores each rule as a markdown file ending in `.local.md` in the `.claude/` directory, and removing that file deletes the rule. For a file called `hookify.my-rule.local.md`, the shell command is `rm .claude/hookify.my-rule.local.md`.